In its notes for incident briefs, the `/brief` skill of Anthropic's legal plugin gives Claude two instructions on preservation and privilege. Claude is to flag any litigation hold or preservation obligations immediately. It is also to note privilege considerations and, if appropriate, mark the brief as attorney-client privileged / work product. The skill assists with legal workflows but does not provide legal advice, and its briefings should be reviewed by qualified legal professionals before being relied upon.